**Can federation rules be managed through the Claude Admin API too, or is it limited to people and keys?**

Federation rules are covered. The Admin API manages five groups of resources:

- organization members and their roles
- organization invites
- workspaces and their members
- API keys
- service accounts, federation issuers and federation rules

The last group has a stricter requirement than the others. The endpoints for service accounts, federation issuers and federation rules accept only an access token with the `org:admin` scope, sent in the `authorization: Bearer` header. A Console Admin API key, a personal key or a service account key can't manage those three resource types. In a Claude Console organization, sensitive actions such as inviting a member also require that token by default.